**Q: In `stop-agent-on-close.yml` of the riv2025-long-horizon-coding-agent-demo, changing the region at the top of the file should be enough for my fork, shouldn't it?**

It won't be. LEARNINGS.md in Anthropic's archived AWS re:Invent 2025 demo finds four hardcoded values in this GitHub Actions workflow, each marked "[must fix]" because it breaks any new deployment. The top-level `env.AWS_REGION` (`us-east-1`) is only the first.

The inline Python script's `AGENT_ARN` string contains both the account number and the region. The fallback of `os.environ.get('AGENTCORE_AGENT_ID', ...)` is the original AWS Bedrock AgentCore runtime ID. The boto3 client ignores `env.AWS_REGION` and uses a fixed string:

```python
boto3.client('bedrock-agentcore', region_name='us-east-1')
```